New to her company's Anthropic setup, a junior administrator named Lien wants a quick terminal command to see a bot identity's workspaces. She is unsure which headers to send and what belongs in the credential variable.

The Claude API's List Workspaces For Service Account endpoint can be called with curl:

```bash
curl https://api.anthropic.com/v1/organizations/service_accounts/$SERVICE_ACCOUNT_ID/workspaces \
    -H 'anthropic-version: 2026-10-21' \
    -H "Authorization: Bearer $ANTHROPIC_API_KEY"
```

The `anthropic-version` header is an optional string, set here to `2026-10-21`. The credential travels in the `Authorization: Bearer` header. Despite the variable name `ANTHROPIC_API_KEY`, its value must be an OAuth access token with the `org:admin` scope, and an Admin API key is not accepted. Lien obtains the token from `ant auth login --scope org:admin` or a workload identity federation rule, and sets `SERVICE_ACCOUNT_ID` to the ID of the service account.